**Questions and answers for a trial site: monitoring, audits and quality checks**

The answers reflect what the clinical-trial-protocol skill in Anthropic's anthropics/healthcare repository has Claude include in protocol Sections 10.7 and 10.8.

*Who examines a site besides the monitor?*
The sponsor's quality assurance department conducts periodic audits, and the FDA may inspect either routinely or for cause. Sites maintain study files in inspection-ready condition.

*Which regulatory documents does the monitor review?*
The review covers institutional review board (IRB) approval, informed consent forms, the CV of the principal investigator, training documentation and the delegation log.

*What else does monitoring cover?*
Alongside comparing entered data with original records, the monitor verifies signed consents and confirms eligibility for a sample of participants. The monitor checks that serious adverse events were reported to both sponsor and IRB within the required timeframes, and verifies accountability records for the drug or device. Identifying protocol deviations and reviewing the completeness and quality of data complete the list.

*Which written procedures apply?*
There are two sets of standard operating procedures (SOPs), and training on them is required. Site SOPs address matters such as informed consent, adverse event reporting and lab processing. Sponsor SOPs span all aspects of study conduct, including monitoring, data management and safety reporting.

*What happens when a value is out of range?*
Automated range, consistency and logic checks run in the electronic case report form, and the system issues a query for out-of-range or inconsistent data.

*How are deviations handled?*
Every protocol deviation is documented and tracked. Recurring deviations call for corrective and preventive actions, abbreviated CAPA.

*How is quality measured?*
Study team meetings review metrics tracked over time: query rates, deviation rates, enrollment rates and monitoring findings.